**Finding out which images and documents came with a prompt**

A Claude Code hook that needs to know whether a prompt included images or documents can read them from its input on v2.1.348 or later. Each item is listed with a `type` of `image` or `document`, possibly a `media_type`, and possibly the `file_path` of a saved image. Path references such as `@` mentions are left off the list. This list is the `attachments` array given to `UserPromptSubmit` hooks. The same hooks also learn a session's custom title, when one exists, through `session_title`.